**Q: Users of my PHP tool pick a Claude model from a dropdown, and I'd like to show how much text that model can take in. Can I get that number from the API, and what's it called?**

The number you want is the model's context window, and the Claude API PHP SDK exposes it as `maxInputTokens`. Fetch the chosen model by its ID with `$client->models->retrieve($id)`, which returns that one model, and read the property:

```php
$model = $client->models->retrieve('claude-opus-5-6');
echo $model->maxInputTokens, "\n";
```

Swap in whichever ID the user selected. To fill the dropdown in the first place, loop over `$client->models->list()->pagingEachItem()` and collect each `$model->id`.